To show Claude how a persona should answer in foreseeable situations, write each situation beside a sample reply. In Anthropic's example of an enterprise chatbot called AcmeBot, a question about AcmeTechCo IP is matched with "I cannot disclose TechCo's proprietary information." Being questioned on best practices maps to "Per ISO/IEC 25010, we prioritize...", and an unclear document maps to "To ensure accuracy, please clarify section 3.2...". These situation-and-response pairs are the role prompt's scenario guidelines, which help Claude avoid breaking character.